**Do I have to spell out an expiry when I hand-mark my Claude system prompt for caching? Five minutes would be plenty for us.**

No expiry field is needed. Five minutes is the default time-to-live (TTL) for Claude API prompt caching, so `cache_control: { type: "ephemeral" }` on the block is enough. Write `system` as an array holding a text block, and put the marker on that block. Here is the full call in the TypeScript SDK:

```typescript
import Anthropic from "@anthropic-ai/sdk";

const client = new Anthropic();

const response = await client.messages.create({
  model: "claude-opus-5-6",
  max_tokens: 16000,
  system: [
    {
      type: "text",
      text: "You are an expert on this large document...",
      cache_control: { type: "ephemeral" }, // default TTL is 5 minutes
    },
  ],
  messages: [{ role: "user", content: "Summarize the key points" }],
});
```

You would add `ttl: "1h"` inside `cache_control` only if you wanted the entry to last 1 hour.